**Q: I assumed Claude Security members can only ever open projects that someone shared with them. Is that always true?**

Not always. Claude Security has an organization setting called "View all projects", which controls whether members may open every project in their workspace. That reach includes archived projects and projects that were not shared with them.

If you want to know when the setting changed, query the Claude Compliance API with `GET /v1/compliance/activities`. A `ClaudeOrganizationSettingsUpdated` activity carries an `updates` array, and a change to "View all projects" appears there as type `claude_security_view_all_projects_enabled`, with `previous_value` and `current_value` each an optional boolean or null. Viewing is distinct from triaging findings across projects, which falls under a different setting named "Triage all projects".